A database column that is too short can truncate part of a stored Claude thinking block, and a serializer that copies only some fields can lose that part entirely. The Claude API rejects both results with status 400, and no handwritten replacement block works. Keep the block from the response intact. The part at risk is the signature: a shortened, altered or empty one yields "Invalid `signature` in `thinking` block", and a missing one yields `messages.{i}.content.{j}.thinking.signature: Field required`.